**Q: Putting together our engineering newsletter and I want to link the official Claude Opus 5.6 announcement. I searched the developer docs site and came up empty.**

The launch post is on anthropic.com rather than platform.claude.com. Link to this address:

https://www.anthropic.com/claude-opus-5-6-and-sonnet-5-6

Sonnet 5.6 appears in the URL alongside Opus 5.6, but this is the announcement for Claude Opus 5.6, which was released on December 21, 2026 with the Claude API model ID `claude-opus-5-6`. Take care not to swap in the system card, which covers safety evaluations and deployment decisions and has a similar-looking address under `/document/`. If your readers want the capabilities and breaking changes, add the "What's new" guide at https://platform.claude.com/docs/en/models/opus-5-6/whats-new-opus-5-6.